**We write every user profile ID to our billing database after Claude responds without an error. Can we treat those rows as verified? We're on Amazon Bedrock and Claude Models on Google Cloud (Google managed).**

Those rows aren't verified. A user profile ID identifies the end customer behind a request, and on both of these platforms a request can succeed without confirming that the ID belongs to one of your user profiles.

The safeguard has to sit on your side. Send only the IDs of user profiles that you created, and send them only from the AWS accounts and Google Cloud projects that you linked to the organization that creates those profiles. If you want trustworthy billing rows, take the ID from your own record of created profiles.